**Q: On my phone, can I block Claude from reading my bank accounts in chats, or at least make it check with me first?**

Both are possible in Claude for iOS and Android, through the setting for Plaid, the network that links your banks to Personal Finance (beta; US only; Pro, Max, and Ultra plans). Tap "+" beside the message box, then "Connectors," then "Plaid." Under "All tools" (labeled "Set all tools" on Android), pick one:

- **"Blocked"** turns Plaid off.
- **"Always allow"** turns it back on.
- **"Needs approval"** makes Claude ask before each read, except when the chat is set to "Automatically approve."

Whatever you choose carries over to new chats as well.